Sending a text message with Zoom's Send an SMS API is tied to a classic OAuth scope that has no other associated API. The Zoom plugin for Claude, found at partner-built/zoom-plugin in anthropics/knowledge-work-plugins, files this scope under the SMS category of its oauth skill's classic scopes reference and names it `contact_center_sms:write:admin`.